**Q: Someone mentioned an "updates" setting for how thinking is displayed. Does the C# SDK have it, and is it a beta feature?**

It does. Version 12.43.0 of the Anthropic C# SDK, released 2026-08-26, added `updates` as a thinking display mode, and that release marked it as beta. You need 12.43.0 or later for SDK support.

That version also added support for Organization API endpoints. Those endpoints were later declared generally available in version 12.52.0 (2026-09-30), so 12.43.0 is where C# support for them began and 12.52.0 is where they reached general availability.